What happens next depends on who the customer is when a Claude Platform vendor invites it to seek zero data retention (ZDR) from Anthropic. A company lacking an Anthropic organization sets one up first. A company Anthropic has already approved skips the application and links its user profile. Where an application is filed, only an admin of the customer's Anthropic organization can file it. All of these begin from the enrollment link that the vendor creates for the customer's user profile.